# Review comments on a workspace-provisioning runbook for Claude Platform on AWS

The draft under review describes how a team manages workspaces on Claude Platform on AWS through the Admin API:

```text
1. Look up an existing workspace ID and send it as anthropic-workspace-id
   so the create call is accepted.
2. Create all workspaces through the us-west-2 endpoint; call them from any region.
3. To archive, put the target ID in the anthropic-workspace-id header.
4. If the script fails, any Claude Console user can do this by hand.
```

**Step 1 is unnecessary.** Inference and resource requests pass a `wrkspc_` ID (such as `wrkspc_01AbCdEf23GhIj`) in `anthropic-workspace-id`, but the Admin API workspace endpoints don't require that header. Create and list operate on the organization.

**Step 2 will break.** The endpoint you call to create a workspace fixes its AWS region, and a workspace is bound to that single region. Everything this step creates could be accessed only through the `us-west-2` endpoint. Call each region's endpoint for the workspaces that belong there.

**Step 3 puts the ID in the wrong place.** Get, update, and archive identify the workspace by the ID in the URL path.

**Step 4 overstates the fallback.** Creating, renaming, and archiving from the Claude Console **Workspaces** page takes the Admin role. The AWS Console has its own **Workspaces** page that performs the same three operations, so the runbook should list it too.

Suggested revision:

```text
1. Create through the endpoint of the intended region; no workspace header needed.
2. For get, update, and archive, pass the workspace ID in the URL path.
3. Manual options: AWS Console Workspaces page, or
   Claude Console Workspaces page (Admin role).
```